# Worked example: a first message to Claude from PHP

The following program uses the Anthropic SDK for PHP to send one greeting to Claude and print the reply.

```php
<?php

use Anthropic\Client;
use Anthropic\Messages\Model;

$client = new Client(
  apiKey: getenv('ANTHROPIC_API_KEY') ?: 'my-anthropic-api-key'
);

$message = $client->messages->create(
  maxTokens: 1024,
  messages: [['role' => 'user', 'content' => 'Hello, Claude']],
  model: Model::CLAUDE_OPUS_5_6,
);

var_dump($message->content);
```

**The imports.** Two classes are brought in. `Anthropic\Client` is the API client, and `Anthropic\Messages\Model` holds constants that identify models.

**The client.** The constructor receives the API key through the named argument `apiKey`. Here the key comes from the `ANTHROPIC_API_KEY` environment variable, and the string `'my-anthropic-api-key'` after `?:` stands in when the variable yields nothing.

**The request.** A message goes out through `$client->messages->create(...)`. All three arguments are passed by name, and the names are written in camelCase, which is visible in `maxTokens`. This call sets `maxTokens` to 1024.

**The conversation.** The `messages` argument is an outer array whose elements are associative arrays. Each element has a `role` key and a `content` key. This example has one element, with the role `user` and the text `Hello, Claude`.

**The model.** `Model::CLAUDE_OPUS_5_6` is one of the constants on `Anthropic\Messages\Model`, and it is handed to the `model` argument directly.

**The reply.** The call returns a message object, stored here as `$message`. What Claude answered is found in that object's `content` property, so the last line passes `$message->content` to `var_dump` for display.